# Worked Example: One Call to List Compliance Roles

Suppose a developer wants to see what the Claude Compliance API returns for an organization's roles. With the organization's UUID in `ORG_UUID`, the developer runs this curl command, which sets `anthropic-version` to `2026-10-21` and presents a Compliance API key as a Bearer token:

```bash
curl https://api.anthropic.com/v1/compliance/organizations/$ORG_UUID/roles \
    -H 'anthropic-version: 2026-10-21' \
    -H "Authorization: Bearer $ANTHROPIC_COMPLIANCE_API_KEY"
```

Anthropic's sample 200 response looks like this:

```json
{
  "data": [
    {
      "id": "rbac_role_01SGBg3kEnZrdsVR2QmyJbvD",
      "created_at": "2025-03-12T18:22:41.123456Z",
      "description": "Full administrative access to organization settings and members",
      "name": "Organization Admin",
      "updated_at": "2025-03-14T09:05:17.456789Z"
    }
  ],
  "has_more": true,
  "next_page": "cGFnZV90b2tlbl9leGFtcGxlXzE3MzQ1Njc4OTA="
}
```

Start at the outer level, where three fields appear. `data` is the array of roles, `has_more` is a boolean, and `next_page` is a string here, although it can also be null.

Inside `data` is a single role, and it shows all five fields that a role object has: `id`, `created_at`, `description`, `name` and `updated_at`. The value `rbac_role_01SGBg3kEnZrdsVR2QmyJbvD` is the role's identifier, a string known as a tagged ID. The role is named "Organization Admin", and its description says that it has "Full administrative access to organization settings and members". Both `name` and `description` are strings.

To print a readable list, the developer loops over `data` and outputs each role's `name` next to its `description`, adding `id` wherever the role has to be identified exactly.